**I figured asking Claude Cowork to "analyze the market" would be more thorough than picking a few companies. Isn't broader better?**

For a competitive teardown, narrower works better. A request about "the market" or a whole category becomes a survey that nobody finishes. Naming two or three specific products keeps the research targeted and leaves you with a matrix people can read.

Thoroughness comes from listing the sources to browse. Tell Claude to look at each competitor's "product, docs, changelog, pricing page, and recent reviews." That list sets the scope of the research, so the teardown covers what the competitors ship, what they charge and what their customers actually say.